**Troubleshooting Claude Platform integrations after the December 18, 2026 changes**

**Symptom: TLS handshakes to the Claude API fail.**
The certificates for the Claude API, Claude Console, and claude.ai are moving to P-384 keys. Most clients handle this with no changes. The ones at risk are clients and proxies that use TLS 1.2 without P-384 support. Enable TLS 1.3, which is the recommended fix, or enable P-384. If you pin these certificates, check your pins as well. TLS 1.3 is the longer-lasting choice, because the Claude API will require it in the future.

**Symptom: an MCP tool returns an image, but the image isn't in the response.**
For the MCP connector, images from MCP tools are a beta feature. Check that the request carries the `mcp-client-2026-11-21` beta header. With it, Claude receives the images a tool returns, and you find them in the response's `mcp_tool_result` block.

**Symptom: a Claude Enterprise report filtered by product shows less usage than expected.**
Look at the filter. Part of Claude Science plugin use is now recorded under the `science` product and no longer under `chat`, `cowork`, or `chat_cowork_unified`. You will see this in the Usage and Cost Analytics API and in the Claude Enterprise Analytics API's usage and cost reports. If the filter lists one of those three products, add `science`. Two details matter when you compare periods: usage from before the change is not reassigned, and `science` includes the Claude Science app in addition to the plugin use, so the filtered total can include app usage that the old filter left out.